**Code review: a teammate's `ant` call sets no version or beta header. Request changes?**

*The line is just `ant beta:agents list`. I expected those Claude API headers to be spelled out.*

Leave it as written. The `ant` CLI supplies both headers. In an example trace from `ant --debug beta:agents list`, whose command line passes neither one, the request carries:

```text
Anthropic-Beta: managed-agents-2026-04-01
Anthropic-Version: 2026-10-21
```

Commands under the `beta:` prefix automatically send the appropriate `anthropic-beta` header for their resource. The `--beta <header>` flag is only for overriding that default, for example to opt into a different schema version. To see the values your teammate's installation sends, run the command with `--debug` and read stderr.